# Troubleshooting: a Claude Agent SDK agent finishes but no telemetry arrives

**Symptom.** An agent built with the Claude Agent SDK (Python or TypeScript) completes its task normally, OpenTelemetry variables are set, and the backend shows nothing or shows only some signals.

**Why there is no error.** The SDK does not generate telemetry. It launches the Claude Code CLI as a child process, talks to it over a local pipe and passes it configuration, and the CLI exports directly to the collector. When the OTLP (OpenTelemetry Protocol) endpoint cannot be reached or refuses the data, the CLI discards the telemetry and the agent keeps running. By default the application is not told.

**Check 1: look at the collector.** After the task completes, search the collector's logs for incoming spans, metrics and log events. That is how working export is confirmed.

**Check 2: surface exporter errors.** Set `CLAUDE_CODE_OTEL_DIAG_STDERR=1` alongside the exporter variables and run again. Read the errors through the SDK's `stderr` callback in Python or its `stderr` option in TypeScript.

**Check 3: metrics and log events arrive, but spans do not.** Traces are in beta and need two variables, `OTEL_TRACES_EXPORTER` and `CLAUDE_CODE_ENHANCED_TELEMETRY_BETA=1`. The other two signals work without the beta variable, so forgetting it affects only traces, which hold the spans for each interaction, model request, tool call and hook.

**What not to try.** Switching an exporter to `console` in order to see the data in a terminal is the wrong move when running through the SDK. The `console` exporter writes to standard output, and the SDK uses standard output as its message channel. Keep the exporter values at `otlp`. To examine telemetry on your own machine, start a local OpenTelemetry Collector and set `OTEL_EXPORTER_OTLP_ENDPOINT` to its address.